At a genealogy website, the record-matching jobs are in Python and the member-facing app is in Ruby. A reviewer spots `anthropic` at version `2.25.0` in both dependency lists and suspects a copy-and-paste mistake.

Both entries are correct, because two separate Anthropic SDKs for the Claude API share that name and that latest version number. The registry tells them apart.

The Python SDK is the `anthropic` package on PyPI, latest `2.25.0`. It supplies both a sync and an async client, and it uses Pydantic models. The batch jobs can use the sync client while concurrent code uses the async one.

The Ruby SDK is the `anthropic` gem on RubyGems, also latest `2.25.0`. It comes with Sorbet types and streaming helpers, which suit the member app when it shows Claude's family-history summaries as they arrive.